The canvas-design skill in Anthropic's anthropics/skills repository opens its "FINAL STEP" by telling Claude that the user has already given feedback on the artwork. According to the skill's instructions, the user said the work "isn't perfect enough" and must be pristine, a masterpiece of craftsmanship, as if it were about to be displayed in a museum. The feedback is written into the skill file itself, and it sets up the refinement pass that follows.